**My team is picky about how our spreadsheets are laid out. How should I ask Claude so the result fits what we already use?**

Put two things in the same prompt: the skill you want Claude to use and the format the output needs. Do this whenever a deliverable has to fit an existing workflow. With Claude for Financial Services Skills (research preview, waitlist access for Claude for Financial Services users), such a prompt could read:

"Build a comps analysis for ABC Corp with five public peers. Include valuation multiples and operating metrics for each peer, and a short write-up of the peer selection rationale. Please use the comps analysis skill."

The last sentence names the skill, and the rest describes the output's shape. Naming skill and format together is a habit that applies beyond these six financial Skills.